**Q: On a product listing with hundreds of "add to cart" buttons, how much should my browser code send back to Claude?**

Two limits apply, and your executor (the application code behind the browser use tool, `browser_toolset_20260801`) applies both, since the API doesn't enforce them.

For `find`, which matches elements against a natural-language description, return 20 matches at most, however many buttons qualify.

For `read_page`, which returns the accessibility tree as text, stop at 50,000 characters and state in the text that the output was capped. That note is the cue for Claude's next step, a narrower read: either a smaller `depth`, or a `ref` that limits the read to one element's subtree. Support both inputs so that a follow-up like this one works:

```json
{ "ref": "ref_2", "depth": 5 }
```